# Code review: reading a destination's workspace list on Claude Platform on AWS

A teammate submitted a shell step that fetches the workspaces on a telemetry destination's workspace list. It calls the beta List Telemetry Destination Workspaces endpoint on Claude Platform on AWS:

```bash
curl https://aws-external-anthropic.$AWS_REGION.api.aws/v1/organizations/telemetry_destinations/$DESTINATION_ID/workspaces \
    -H 'anthropic-version: 2026-10-21' \
    --aws-sigv4 "aws:amz:$AWS_REGION:aws-external-anthropic" \
    --user "$AWS_ACCESS_KEY_ID:$AWS_SECRET_ACCESS_KEY" \
    -H "x-amz-security-token: $AWS_SESSION_TOKEN" \
    -H "anthropic-workspace-id: $ANTHROPIC_AWS_WORKSPACE_ID"
```

The change description says the step saves `data` as "the full list, oldest first."

**Signing: approved.** `$AWS_REGION` appears both in the host and in the `--aws-sigv4` string, the access key and secret key go through `--user`, and the `x-amz-security-token` and `anthropic-workspace-id` headers are present.

**Headers: approved.** The endpoint accepts `anthropic-version`, a string, and `anthropic-beta`, an array of AnthropicBeta values, and both are optional. Sending the first and leaving out the second is acceptable.

**Destination ID: add a comment.** `DESTINATION_ID` fills the `destination_id` path parameter, so note that it holds a `tdst_...` string.

**Ordering: fix the description.** The `data` field is an array of `BetaTelemetryDestinationWorkspace` entries sorted newest first, the opposite of what the description says.

**Completeness: changes requested.** This request sends no `page` parameter, so it gets only the first page. The step ignores `next_page`, which is a string cursor when more entries remain and null on the final page. To produce the full list, the step has to resend the request with `page` set to each `next_page` value until that value is null.